# One error code, two meanings: EFS 404s and 403s by arrangement

Platforms can offer Enterprise Frontier Safeguards (EFS) on Claude Platform in two arrangements. In one, the platform downloads an eligibility list and marks eligible customers. In the other, customers apply to Anthropic directly, and the platform neither gets the list nor marks anyone. The arrangement decides whether an error is a fault.

| Symptom | Platform marks customers | Customers apply directly |
| --- | --- | --- |
| 404 on the request for the newest list version | Investigate | Expected, no fix needed |
| 403 on a request that marks a customer | Ask the Anthropic account team | Expected, no fix needed |

**Investigating the 404.** For a platform that marks its customers, the download works only when the organization is approved to offer EFS and has also accepted the EFS terms. A credential from the platform's internal organization is another cause to rule out. The same checks apply to an empty `data` list. If the error persists or the list is empty, the account team takes over. A marking platform that can't use the API can ask that team for the list; each version arrives as a CSV file along with its version ID.

**Reading status under direct application.** Such a customer has no mark, and the EFS status on their user profile, `programs.efs`, can stay empty until Anthropic approves them. One check is still worthwhile: retrieve the individual user profile again without any beta whose name starts with `user-profiles-`, since some of those omit `programs`. If the status remains empty, ask the customer where their application stands.